**If I hand Claude a multi-step job on a GitHub issue, do I just sit and wait, or can I see how far along it is?**

You can follow along. Progress tracking is one of the features of Claude Code Action, Anthropic's Claude Code action for GitHub pull requests and issues. It shows visual progress indicators in the form of checkboxes, and those checkboxes update dynamically as Claude completes tasks. When you look at the indicators partway through a job, their state tells you which tasks Claude has finished so far.